`service.version` is one of the resource attributes that Claude Code exports with its OpenTelemetry metrics and events. It holds the Claude Code version. There is one exception: a local session from the Code tab in the Claude Desktop app reports the version of the Desktop app by default, so the value from such a session isn't a Claude Code version number.